**Meeting minutes: Claude ticket routing working group**

*Attendees:* support operations lead, two backend engineers, infrastructure engineer.

**1. What triggers routing**

The support lead asked whether a ticket system such as Zendesk can start the router by itself. A backend engineer explained that this is the push-based approach: the ticket system triggers our code by sending a webhook event, a notification delivered to our routing service. The service then classifies the ticket's intent with Claude and routes it. Our code would not be pulling tickets on a schedule, which is how the pull-based approach works.

**2. Costs of each option**

The infrastructure engineer pointed out that push-based routing, while more web-scalable, needs us to expose a public endpoint. The group noted that pull-based routing has a different drawback. It might make unnecessary calls to the ticket system when the pull frequency is too high, and it might be overly slow when the frequency is too low.

**3. What settles the choice**

All agreed that preference alone cannot decide this, because the choice depends on the APIs that the support ticketing system provides. No decision was taken. The item returns once those APIs have been reviewed.

**4. Work that can start now**

The workflow itself can move ahead in the meantime. The Claude Console at https://platform.claude.com/dashboard is a place to begin building the routing workflow and to evaluate it.

**Actions**

- Backend: list the ticketing system's APIs for sending webhook events and for retrieving tickets.
- Infrastructure: report what exposing a public endpoint would involve.
- Support operations and backend: start building and evaluating in the Claude Console.